**I'm running a workshop on building with Claude. What should attendees have ready, and what do I tell them they're connecting to?**

Attendees need two things to use the Claude API: a Claude Console account, at `https://platform.claude.com/`, and a way to authenticate.

As for what they're connecting to, the Claude API is a RESTful API served from `https://api.anthropic.com`. It gives a developer's own code access to Claude models and to Claude Managed Agents, so a program can send messages to Claude or run agent sessions in managed cloud sandboxes.

For an opening exercise that needs no code, send everyone to the playground in the Claude Console at `platform.claude.com/playground`, where they can try the API in a browser first.